Claude Code looks up a plugin's dependency in the same marketplace as the plugin that declares it, unless the declaration says otherwise. To point at a different marketplace, which an allowlist must permit, or to restrict versions with a semantic-version range, write the `dependencies` entry as an object of string fields. The range goes in `version`, the other marketplace goes in `marketplace`, and the one required field, matching the dependency's marketplace entry, is `name`.

```json
{ "name": "audit-logger", "version": "^2.0", "marketplace": "your-shared-marketplace" }
```